The `supplier-quote-request` skill in the Claude for Manufacturing plugin describes sending a supplier the wrong revision as "the classic and expensive error this skill exists to prevent." Its explanation of the cost is that nothing goes wrong for months. The supplier quotes the drawing it received, wins the business, tools up, and ships parts that are correct against its print and wrong against the buyer's. A lucky plant finds out at first article, and an unlucky one finds out at the customer.